`middleware:` and `request_options:` are the two arguments that together set up SDK-side refusal retries in the Anthropic Ruby SDK, a beta mechanism for providers without server-side fallback support. The first is given when the client is created and holds `Anthropic::BetaRefusalFallbackMiddleware`, whose constructor takes an array of model hashes with that provider's model ID. The second is given on every `client.beta.messages` call and carries the conversation's state object. `fallbacks` stays out of the request.

```ruby
client = Anthropic::Client.new(
  middleware: [Anthropic::BetaRefusalFallbackMiddleware.new([{model: backup_id}])]
)
state = Anthropic::BetaFallbackState.new

client.beta.messages.create(
  model: primary_id,
  max_tokens: 16000,
  messages: messages,
  request_options: {fallback_state: state}
)
```